Two engineers at a home-electronics retailer have been inventing test prompts at their desks and are running out of ideas. Their manager asks who else should help and how many tests are enough.

Anthropic's guide to the anatomy of effective commerce agents (September 2026) recommends designing eval cases with subject-matter experts who see failures firsthand, such as team members in Product, Legal, Merchant Ops, Customer Care, and Category Management. It says real failures make the best evals, and it calls 50-100 eval cases per user flow a good starting point.

The guide names further ways to grow the suite. Production transcripts are a great stream for sourcing new cases, especially the tricky ones. Coding agents are good at generating additional cases and adversarial variants. It also asks for variety across case types, from core requests to safety and interface checks.